The `/tabular-review` skill in Anthropic's corporate-legal plugin ranks its failures by severity. A cell with `state: answered` whose quote does not match the reviewed document counts as a higher-severity failure than a cell marked `unclear` (something is there but cannot be classified confidently) or `needs_review` (a human must make the call). The skill's reason is that such a cell misrepresents the evidence trail. Its instruction to Claude is therefore brief: "Downgrade aggressively."